**Once Claude has drawn a diagram in our chat, that's the final version, right? I assume I'd have to start over if I wanted it changed.**

No, starting over isn't needed. With the in-line visualization feature that Anthropic announced in beta on March 12, 2026, Claude can create custom charts, diagrams and other visualizations within its responses and then tweak and modify them as the conversation develops. After Claude has produced a visual, you can ask for adjustments, or you can ask to dig in deeper. For example, if a diagram in the chat doesn't show what you wanted, you can request the change in your next message.